A team building a release pipeline wants one helper that reads untrusted web pages and another that pushes to their repository, and plans to run both beneath a single parent agent with different network access.

Under the openshell-policy reference in anthropics/claude-quickstarts, which runs Claude Managed Agents sessions' tools in NVIDIA OpenShell sandboxes, that split will not hold. Sub-agents share their session's sandbox, token and policy. Whatever the policy lets one sub-agent reach, it lets the others in the same session reach too.

The architecture document's advice is to give different trust levels different sessions and profiles. A profile is the per-kind-of-agent configuration with its own `policy.yaml`, and each kind of agent has its own ceiling, the signed file limiting its network access. The team should run the page reader and the pusher as separate sessions under separate profiles.